**Q: Real output token total for one `query()` call, Claude Agent SDK, TypeScript. Where?**

Read it from the result messages. The API reports the true output count at the end of a response, and Claude Code adds it to the result message. A call can emit more than one result, for example one per user turn in streaming input mode, and each result's `usage` covers only its own turn. Add them up:

```typescript
import { query } from "@anthropic-ai/claude-agent-sdk";

let outputTokens = 0;
for await (const message of query({ prompt: "Summarize this project" })) {
  if (message.type === "result") {
    outputTokens += message.usage.output_tokens;
  }
}
```

This sum covers the main loop. For a figure that includes subagents, read `modelUsage` on the result. Skip `output_tokens` on assistant messages, which is a placeholder.